Sending a message to a Claude Managed Agents session and only afterward connecting to listen creates a race condition: the session may emit events before you are connected, and the new connection will not carry them. The cause is how the session event stream, a beta feature for real-time updates, behaves, since its delivery begins at the moment of opening. Reversing the steps, so that the stream is open before anything is sent, removes the race.